Sometimes the original record of a defect never says how many parts were found. A nonconformance report in Anthropic's claude-for-manufacturing plugin must not supply a number to fill that gap. It leaves the found quantity null and explains what the record does contain, such as a single measurement written in free text. Under the plugin's NCR contract, the null goes in `qty_found`, and the explanation goes in `qty_found_reason`, which is required whenever `qty_found` is null.